# Design note: why the resolved client address matters in a Claude apps gateway

Several protections in the Claude apps gateway are keyed to the client's IP address as the gateway resolves it, using the proxies listed in `listen.trusted_proxies` in `gateway.yaml`.

**Sign-in rate limits count per IP.** `rate_limits.device_authorization` allows a `max` of 30 per `window_seconds` of 600 by default on the unauthenticated device-authorization endpoint. `rate_limits.device_verify` allows 10 per 600 seconds for `user_code` submissions at `/device`, and it is the control that keeps someone from guessing another developer's code. A large organization behind a shared egress IP or NAT should raise the device-authorization limit. Neither limit touches `/v1/messages` inference; both belong to the device-grant sign-in flow.

**Exposure detection reads the same address.** As long as `access_control.allow_cidrs` is empty, serving a client from outside the private ranges produces a logged warning and an `access.public_client` audit event holding the IP, once per process, with the response unchanged. The link-local ranges `169.254.0.0/16` and `fe80::/10` don't count as public, and `/healthz` and `/readyz` are answered before the check.

Resolution can go wrong in two ways:

1. *An unlisted relay.* If a load balancer, port-forward, or tunnel isn't in `listen.trusted_proxies`, the gateway sees the relay's usually private address. The warning stays silent and a private allow list lets the traffic through. List the relay when it belongs there, and keep the gateway and everything ahead of it off the public internet in any case.
2. *A malformed header.* If a trusted proxy forwards an `X-Forwarded-For` entry that isn't an IP address, the gateway warns once about what to check. A request subject to `allow_cidrs` or `deny_cidrs` gets `403` with audit reason `xff_unparseable`. Any other request is served, with rate limits and audit using the proxy's address.